A consultant builds onboarding automation for two clients, a furniture retailer and a regional airline. Both have staff who mention Claude in Slack, and both want scripts that manage how Claude is configured per channel. Before quoting the work, the consultant needs to know whether one approach can serve both.

The tool for this is the Claude Tag API, which changes and audits the Slack channel and workspace settings of Claude Tag (Claude working as a teammate in Slack). Its availability decides the quote. The Claude Tag API is in beta, and only Claude Enterprise organizations can use it. If the airline is a Claude Enterprise organization and the retailer is not, the scripts can be built for the airline alone. The consultant should confirm each client's organization type first and tell the eligible client that the integration rests on a beta API.